**Theme edits that never left the runner**

Tomás builds a marketing site whose theme is a Git submodule. After a session, a colleague pulls the site and finds two problems: some theme edits are missing, and the site points at a theme commit she can't fetch. Claude was never reminded about either.

The sessions run in a Claude Code self-hosted environment, a public beta on Team and Enterprise plans in which a runner process executes cloud sessions on your infrastructure. The reference Stop hook, `stop-hook-nudge.sh`, prompts Claude to commit and push, but it has two gaps with submodules. Uncommitted files inside a submodule trigger no prompt, so that work stays only on the runner's disk. The hook also doesn't check whether a submodule's commits are pushed, so the parent can record a commit nobody else can fetch. Tomás should ask Claude explicitly to commit and push inside the submodule as well as in the parent.